A message to teammates does not need the polish of content sent to prospects or posted publicly, but it is not exempt from the brand's voice. A casual Slack update should still carry the brand's voice attributes, meaning traits such as being direct, data-driven and approachable. This is listed as a key principle in the before/after content examples of the brand-voice-enforcement skill, within the Brand Voice plugin that Tribe AI made for Claude Cowork.